`spend_summary` is populated, as a rule, only while a Claude Enterprise spend limit increase request is `pending`. It then holds live figures for the member: the current effective spend limit and the spend so far this period. Code reading the Spend Limits API must accept `null` in this field. Requests that are `approved` or `denied` have a `null` summary, and a pending request might have one too when the summary could not be computed.